**Failure scenario: a revoked CA breaks the hosts that stayed**

Consider a Claude Enterprise MCP tunnel on three Docker Compose hosts. Host A was set up first and ran the setup component, which makes it the first host. Hosts B and C were added later. The team retires A and asks an Owner to revoke A's certificate authority (CA) under **Certificates**. Requests through B and C fail at once.

**Cause.** An added host uses its first host's CA. Revocation takes effect immediately for every install that still depends on the CA, and failures continue until an Owner adds the CA again or you replace it.

**What would have caught it.** Removal starts with printing and recording the CA fingerprint of each install, stopped ones and those sharing a machine included. On Docker Compose, you do this from each deployment directory; on Helm, with each install's name and cluster context. B and C would have been recorded with each of A's fingerprints. The record also has to cover less obvious cases: both the old fingerprint from your records and any newly printed one for an install partway through a CA replacement, and a CA still served after a return to the old CA or by an install that prints nothing.

**The revocation rule.** The Owner receives only the departing install's fingerprints that are left after you exclude CAs recorded for remaining installs or added hosts, and any new CA that one of them still has to move to.

**The skipped step.** Removing a first host while keeping added hosts that use its certificate is the one case that requires moving the CA. The team should have promoted B by copying all of `data/` except `connect-token` from A with owner and mode unchanged, deleting the transfer copy, keeping the `data/` backup, moving the daily renewal to B, and creating both containers again there.